**A tested starting resolution for agents that operate a screen**

Someone configuring a new agent needs an image size that performs well without overspending. Anthropic's internal testing points to 1080p as a good compromise between those two goals. That finding applies to computer use on Claude Sonnet 5, where the model works from images of the screen. Larger images are possible, since the capability handles various resolutions, but only up to the maximum of 2576px / 3.75MP. A developer's own tests should confirm which size suits the specific use case.